To show Claude's reply piece by piece in a Python program, a developer opens a stream and loops over its text chunks. With the Claude API Python SDK, the stream comes from a `with` block around `client.messages.stream()`, which takes `model`, `max_tokens` and `messages`. The chunks come from the `text_stream` attribute.

```python
with client.messages.stream(
    model="claude-opus-5-6",
    max_tokens=64000,
    messages=[{"role": "user", "content": "Describe a lighthouse"}]
) as stream:
    for text in stream.text_stream:
        print(text, end="", flush=True)
```

Printing with `end=""` joins the chunks into continuous text.